**No regulators listed, no feed check**

Feeds cannot be pulled until it is known which regulators to watch, so a blank watchlist halts the run rather than triggering a fallback. The fix is one regulator at minimum, added through `/regulatory-legal:cold-start-interview --redo` or typed directly into the plugin's config file, `~/.claude/plugins/config/claude-for-legal/regulatory-legal/CLAUDE.md`. Stopping and giving the user those two options is what Claude is instructed to do by the `reg-feed-watcher` skill, which belongs to the regulatory-legal plugin in Anthropic's claude-for-legal repository.